**Quickest way to see what's wrong in my Merchant Center feed using the Windsor.ai plugin for Claude?**

Run this command from the Windsor.ai for Shopping Feeds plugin:

```
/feed-issues
```

It returns the Google Merchant Center products that are in one of three states: disapproved, demoted or pending. The results are grouped by issue, and every issue comes with a count of the products it affects. `/feed-issues` also gives the fix for each issue.